A request that lists a Plugin's installation settings through Anthropic's Plugins API can go without any beta header, provided that it carries `anthropic-version`, for example `anthropic-version: 2026-10-21`. The version header is mandatory in that case. Claude Enterprise organizations calling `GET /v1/organizations/plugins/{plugin_id}/installation_settings` may still include the optional beta header, since the endpoint accepts it. That header is `anthropic-beta: ce-plugins-2026-09-01`.